**Q: Anthropic Java SDK throws at runtime about my Jackson version. Can I switch that off?**

You can, at your own risk. The SDK uses Jackson for JSON serialization and deserialization, and it throws an exception when it detects an incompatible version at runtime. One cause is a Maven or Gradle config that overrides the default version, 2.19.4, so check that first. Versions 2.13.4 and higher are compatible.

When you are certain your version is compatible and the exception still appears, disable the check using `checkJacksonVersionCompatibility` on `AnthropicOkHttpClient` or `AnthropicOkHttpClientAsync`. Be aware that with the check disabled, there is no guarantee that the SDK works correctly.